A subtitle localization service talks to the Claude API without an SDK and asks for translations of entire documentary series. Its parser reads events off the wire and saves every block that closes. After a long job pauses, a half-translated block ends up in the list that the service plans to send back.

The service has Resumable Messages enabled (beta, header `resumption-2026-10-08`), which continues a paused turn with a token. Streaming is the right choice, because these requests should be streamed like other long requests. The parser is missing one rule: when it builds `content` from stream events, it must leave out any block that closes with `incomplete: true`. Only the remaining, complete blocks go into the `assistant` message of the resuming request. The API replays the unfinished block on resume, and it later arrives complete with all of its output.